The Claude API, Anthropic's interface for calling Claude models from code, has no free tier. It also offers no self-serve trial, and a newly created account does not include any free credits. A developer who wants to begin has three routes: purchase credits in the Claude Console, claim the monthly API credits bundled with a Claude Max, Ultra, or Team plan, or, when evaluating for enterprise use, ask the Anthropic sales team about a trial.